**Do I need to export my Slack and email history each morning and upload it so Claude Cowork can summarize it?**

No export is needed. In the Claude Cowork message sweep, Claude reads Slack, Teams and Gmail live through connectors, the links you add between Claude and each tool. Because the reading is live, the topic-grouped roundup shows what is sitting unread at the moment you run it. An exported file would be a snapshot that goes stale. Your setup work is adding a connector for each tool you want included (Microsoft 365 covers Teams), with permissions and access that you control.